An attachment with MIME type `application/msword` or `application/vnd.ms-excel` is not tallied as a document in Claude for Excel, PowerPoint, Word, and Outlook telemetry; it lands in `file.upload.other_count`. The add-in classifies by MIME type, accepting `application/pdf`, `application/json`, `application/xml`, all `text/*` types, and types with `document`, `spreadsheet`, or `presentation` in the name, which covers .docx, .xlsx, and .pptx files. Attachments that pass this test are added to `file.upload.document_count` on `agent.query`, the per-turn root span delivered to your OpenTelemetry collector.